To get a WIN32-only listener method compiling in a Zoom Windows Meeting SDK app, guard it in two places: the declaration in the .h file and the definition in the .cpp file. The Zoom plugin's Virtual Method Implementation Guide traces this kind of compile failure, seen with methods such as `onNotificationServiceStatus`, to a missing guard. That guard is `#if defined(WIN32)` ... `#endif`.

```cpp
// In .h file
#if defined(WIN32)
void onNotificationServiceStatus(SDKNotificationServiceStatus status, SDKNotificationServiceError error) override;
#endif

// In .cpp file
#if defined(WIN32)
void AuthServiceEventListener::onNotificationServiceStatus(SDKNotificationServiceStatus status, SDKNotificationServiceError error) {
    // Empty implementation is fine if you don't need this
}
#endif
```